Tomás has a website repository with `src/` and `tests/` folders inside it. He wants an automated assistant to look through the code, and he has started copying everything into a special scratch directory because he assumes the tool works only from a dedicated location.

With the Claude Agent SDK, Anthropic's Python and TypeScript kit for building autonomous agents, the copying is unnecessary. The SDK can be run from any folder. By default, it has access to the files in that directory and in its subdirectories. If Tomás runs his agent from the repository's top folder, both `src/` and `tests/` are within reach.

The quickstart does begin with a fresh directory, but that is simply a home for the exercise:

```bash
mkdir my-agent
cd my-agent
```

For his own project, Tomás changes into the repository folder and runs the agent there.